Read, propose, apply, rerun, report: a round of tuning a Claude-powered app against a fixed eval can follow that order. Transcripts from the train split go to a newly started analyzer, which suggests a single edit. Once the edit is in, every case in the eval runs again, not only the train ones, and the results appear in a status table. With a ceiling such as "8 rounds max" added, this sequence forms an example approach paragraph for a hill-climbing plan.